`computer_20241022` through `computer_20251124` are the API types of the earlier dated versions of Anthropic's computer use tool. In the Anthropic Computer Use Demo sidebar they appear as `computer_use_*` entries. These versions keep a single `computer` tool with an `action` parameter, along with their respective beta headers. A model supports either the newer `computer_toolset_20260801` toolset or the earlier dated versions it was trained with, and the computer use documentation lists each model's supported versions.